**"Something went wrong and I couldn't finish this turn"**

"Something went wrong and I couldn't finish this turn. Mention me to retry." is the catch-all error in Claude Tag, the Claude app in Slack. Claude posts it when a turn stops mid-task and the error matches none of the more specific messages, so the cause varies. Mention Claude in the same thread, and it picks up where it stopped. If every retry brings the message back, give feedback from the thread where it happened.